Arnab Bose, Chief Product Officer at Asana, said in Anthropic's September 29, 2026 article that "today every team is part human, part agent." He described the work Asana designs for as "one shared context that both humans and agents can work from, with a distinct identity for every agent so its contributions and access can be audited, and a durable record of what agents can learn so the team's knowledge compounds instead of evaporating."